New hires at Mei's company keep running her Claude Code slash command on freshly set-up laptops, where it stops halfway because some program it needs was never installed. She wants it to check up front and say what is absent.

The dependency-aware example in the marketplace-considerations reference (command-development skill, plugin-dev plugin, anthropics/claude-plugins-official) does this by looping over the required tools, which are git, jq and node in the example. Each tool that `command -v` cannot find is appended to a `MISSING_DEPS` variable:

```
MISSING_DEPS=""

for tool in git jq node; do
  if ! command -v $tool > /dev/null; then
    MISSING_DEPS="$MISSING_DEPS $tool"
  fi
done
```

Afterward the command tests `[ -n "$MISSING_DEPS" ]`. When that is true, it reports the missing dependencies, lists installation links for the tools, tells the user to install them and try again, and exits instead of continuing. Otherwise it confirms that all dependencies are available and carries on.